**I figured that with all our financial tools connected, I could just tell Claude "analyze this company" and get what I need. Why is the result off target?**

Connecting multiple tools and sources gives Claude access to a vast amount of financial data. When a prompt lacks specific references, you may receive more data than you need, or miss specific metrics that are critical to your analysis. Clear direction saves time and improves accuracy.

Name the platform, the metrics and the period, for example: "Using Daloopa, get revenue, operating margins, and free cash flow for the last 12 quarters, plus segment revenue breakdowns." Working with financial data connectors for investment memos uses capabilities available to Claude Enterprise customers and may require provider subscriptions or licenses.